**Writing a runbook for self-hosted Claude Managed Agents. Which startup log strings explain a console with no risk detection, and what does each mean?**

Four strings map to three causes:

| Startup log text | Meaning |
| --- | --- |
| `risk_detection.serve stays off` | The server is set up for several tenants or to reject calls with no workspace, so risk detection is off. |
| `the database has not applied` | The database migration has to run again. |
| `lacks privileges` or `could not be checked` | The servers' database role needs privileges on the new tables. |

Have the runbook say to search the log before restarting the server. It should also cover the other possible causes: your own authorization service, a release without the feature, the `risk_detection.serve` setting, and proxies.